Reviewing a pull request for a factory's remote training tool, Diego notices that the code reconnects to the trainer's picture every time the trainer continues after a break. He asks whether that should happen unconditionally.

The `ScreenShareManager` example for the Zoom Video SDK on Windows, in the Zoom plugin of Anthropic's knowledge-work-plugins repository, makes it conditional. On `ZoomVideoSDKShareStatus_Resume`, it re-subscribes the share canvas only if two things hold: the share is already tracked, meaning its helper `FindSubscription` finds a record for the share action, and that record's `isSubscribed` flag is false. The example notes that the subscription remains active during a pause. When re-subscribing is needed, it calls `subscribeWithView` on its share window with `ZoomVideoSDKVideoAspect_Original` and sets the flag:

```cpp
auto* sub = FindSubscription(action);
if (sub && !sub->isSubscribed) {
    IZoomVideoSDKCanvas* canvas = action->getShareCanvas();
    if (canvas) {
        canvas->subscribeWithView(mainShareWindow_, 
            ZoomVideoSDKVideoAspect_Original);
        sub->isSubscribed = true;
    }
}
```